An organization running its own agentic coding workshops is where Anthropic expects a rollout eventually to arrive. Early adopters lead the sessions and keep producing educational content based on what they have learned themselves. Along the way, as more people take up agentic coding, the original pilot developers turn into internal consultants. Anthropic describes this stage under the heading "Scale through internal expertise" in its guide "Scaling agentic coding across your organization."